**Do subagents get the advisor, and is it judged against my main model or theirs?**

Subagents in Claude Code inherit whichever advisor you configured, and each one runs the pairing check against its own model. The advisor is the deprecated feature that lets Claude consult a second model, and the check requires it to rank at or above the model calling it.

As a result, an advisor that ranks too low for your session's main model may still be used by a subagent. Suppose the main model is Opus 5 and the advisor is Sonnet 5.5. Claude Code won't attach that advisor to Opus 5's requests, but a subagent running Sonnet 4.6 satisfies the pairing and may use it.